Three requests land on the same morning for the developer of a community radio station's programming agent. The manager asks who altered the note on jingle order, and when. A producer wants last week's wording back. A host wants an unannounced guest's name gone from old drafts.

All three map to the version endpoints of a Claude Managed Agents memory store (beta). A memory version is an immutable snapshot created by every mutation. Listing versions audits who changed what and when. Retrieving one shows an earlier snapshot, whose `content` can be written back to restore it. Redacting scrubs content from a historical version while preserving the audit trail, though not from a live memory's current head. In Python, with `store` as the store and `mem` as the memory:

```python
versions = client.beta.memory_stores.memory_versions.list(
    store.id,
    memory_id=mem.id,
)
for version in versions:
    print(f"{version.id}: {version.operation}")
```